An auction house runs an assistant that drafts lot descriptions. Two developers each set up its pieces by hand, their copies have drifted apart, and nobody knows which one is right.

The Anthropic Terraform provider can hold the lasting parts of a Claude Managed Agents setup in one configuration. You create these resources once, and they last across sessions:

- `anthropic_beta_agent` for the agent
- `anthropic_beta_environment` for its environment
- `anthropic_beta_deployment` for scheduled deployments
- `anthropic_beta_vault` and `anthropic_beta_vault_credential` for authentication with vaults
- `anthropic_beta_memory_store` and `anthropic_beta_memory` for agent memory
- `anthropic_skill` for skills

The `beta_` types call beta APIs. Everything is created in the workspace that the provider acts in. On the Claude API, the credential determines that workspace and the block's `workspace_id` only checks it. The exception is a personal or service account key scoped to the organization, which acts in the workspace that `workspace_id` names.